**Identifying a research preview tunnel in claude.ai**

A research preview tunnel is an MCP tunnel whose page in claude.ai shows a **Beta** badge or **Beta token**, or lacks a **Connect tokens** section. The Claude Enterprise setup repair steps cover such a tunnel only on release 3.0.0 or later. For an earlier release there are two routes: follow "Upgrading from research preview", or contact your Anthropic account team.